`runner.Close()` and `runner.All()` are the two methods that Go code calls on a Claude Managed Agents session tool runner after creating it with `client.Beta.Sessions.Events.NewToolRunner`. `Close` is deferred first. `All` is then consumed with a `range` loop that inspects the error of each iteration. The loop lets `anthropic.ErrSessionTerminated` pass, tested with `errors.Is`, and panics on every other non-nil error.

```go
defer runner.Close()
for _, err := range runner.All() {
    if err != nil && !errors.Is(err, anthropic.ErrSessionTerminated) {
        panic(err)
    }
}
```